An application calling Claude through Microsoft Foundry has to handle fallback on the client side, following the client-side fallback pattern. Switching between the two hosting options, hosted on Azure and hosted on Anthropic, does not change this. The reason is that Foundry lacks support for server-side fallback, the feature controlled by the `fallbacks` parameter.